**Signing in and connecting a project**

Tobias teaches high school physics and has built a small quiz app for his students using Claude Code. He wants to host it on Vercel, but two preliminary chores worry him: signing in to the hosting service from the command line, and connecting the code on his laptop to the right hosted project.

The Vercel plugin for Claude Code handles both automatically. The first chore is Vercel CLI authentication, meaning the sign-in for Vercel's command-line tool. The second is project linking, which connects his code to a project on Vercel.

To get started, Tobias runs the plugin's setup command in Claude Code, which initializes the Vercel CLI and links his project:

```
/vercel-setup
```

After that, he can run `/deploy` to push the quiz app to production.